With many images in context, a Claude Code conversation can hit the API's tighter pixel limit. Two fixes apply: type `/compact` at the prompt to remove old images, if the message mentions that command, or open a new session that uses fewer images. The number in parentheses comes from the API's own error. The message in question is `An image in the conversation exceeds the dimension limit for many-image requests (3000px)`.